**When the endpoint for deleting Admin API keys was removed**

The endpoint that deletes Admin API keys was taken out on 2026-12-21, and that removal is the whole of what the changelog records for the date. The release in question is 0.5.0 of the Anthropic Terraform provider, Anthropic's public beta tool for managing an organization and its Claude Managed Agents resources as code. Its only official address is `anthropics/anthropic`.